Overused fonts, purple gradients, and predictable layouts mark the "AI slop" aesthetic. To keep Claude Sonnet 5 clear of it, put this brief directive in the system prompt:

```text
<frontend_aesthetics>
NEVER use generic AI-generated aesthetics like overused font families (Inter, Roboto, Arial, system fonts), cliched color schemes (particularly purple gradients on white or dark backgrounds), predictable layouts and component patterns, and cookie-cutter design that lacks context-specific character. Use unique fonts, cohesive colors and themes, and animations for effects and micro-interactions.
</frontend_aesthetics>
```

Developers wanting more depth can read the frontend-design skill, hosted on GitHub under anthropics/claude-code.